Out of habit, a developer joining a bakery chain's order-forecast notes project tries the browser sign-in he used at his last job. The project reaches Claude through AWS, and a teammate tells him that step is irrelevant.

On Claude Platform on AWS (`ant` CLI 1.42.0 or later, newer for `ant apply`), `ant auth login` does not apply. With `AWS_REGION` and `ANTHROPIC_AWS_WORKSPACE_ID` set, `ant` sends requests to the AWS gateway and signs them with SigV4, using whatever the AWS default credential chain finds: `AWS_PROFILE`, SSO, environment keys or a role. His existing AWS SSO session is therefore a usable credential.

The alternative is an API key generated in the AWS Console, set as `ANTHROPIC_AWS_API_KEY` or piped to `--aws-api-key-stdin`. Either way, `ant auth status` shows whether AWS is the active credential.